An aquarium-care assistant needs to distinguish "the server lost this conversation" from "the server won't hold this one," and the developer can't find an obvious field on the exception. For message threads (beta `message-threads-2026-08-12`, Claude Messages API), the distinguishing value is nested at `error.details.error_code` in the error body, with values such as `thread_not_found` and `thread_unsupported_request`. Python code catches `anthropic.APIStatusError` around the `claude-opus-5-6` call and reads `e.body`:

```python
def error_code(e: anthropic.APIStatusError) -> object:
    body = e.body if isinstance(e.body, dict) else {}
    return ((body.get("error") or {}).get("details") or {}).get("error_code")
```

An empty dict stands in at each level that might be absent: a body that isn't a dict, a missing `error` key, or a missing `details` key. An error carrying no code therefore yields `None`. That matches none of the thread codes the handler recovers from, so the original exception is re-raised.